**Q: Zoom virtual camera: what call pushes a frame, and how do I size the buffer?**

The call is `sendVideoFrame` on the stored `IZoomSDKVideoSender`, the object the Zoom Meeting SDK gives a virtual camera for sending video. In the Zoom plugin's Windows example (anthropics/knowledge-work-plugins), `frame` is the OpenCV image read from the file and `yuv` is its YUV420 conversion. The length is `yuv.total() * yuv.elemSize()`:

```cpp
char* buffer = (char*)yuv.data;
int width = frame.cols;
int height = frame.rows;
int frameLen = yuv.total() * yuv.elemSize();

SDKError err = video_sender_->sendVideoFrame(buffer, width, height, frameLen, 0);
if (err != SDKERR_SUCCESS) {
    std::cerr << "sendVideoFrame failed: " << err << std::endl;
}
```

The call returns an `SDKError`, which the example compares with `SDKERR_SUCCESS`, logging anything else as a failure.